**Am I right that Descript's Underlord agent gives everyone the same Claude model by default?**

No. In January 2026, Descript shipped major updates to Underlord, its Claude-powered AI agent for video editing, and the model depended on the kind of customer. Self-serve users got Claude Sonnet 4.5 as their default model, while enterprise customers got Claude Opus 4.6. Descript describes Opus as the tier for enterprise customers who prioritize quality. Underlord also has a model picker, which includes Haiku for fast, iterative sessions alongside the Sonnet and Opus tiers.